**Q: I pay for a Claude Max plan and want to experiment with the Claude API. I've always understood subscriptions and the API to be totally separate, with no API usage included. True?**

That's no longer accurate for your plan. As of October 7, 2026, three Claude plans come with monthly API credits: Max, Ultra, and Team. Being on Max puts you in that group.

The credits are something you claim. Anthropic's guide titled "API credits for Max, Ultra, and Team plans" explains how to do that, so read it before you start experimenting. If you're advising colleagues on other plans, note that the announcement names only Max, Ultra, and Team.